The page at claude.ai/upgrade is where an existing individual Claude account moves up to the Team plan. It serves people who already have a Free, Pro or Max account registered on their work email. Such a user signs in to that account first, then opens claude.ai/upgrade and follows the steps shown to create the Team.